**`tsconfig.json` for a manually set up MCP App**

The `tsconfig.json` in an MCP App manual setup targets modern JavaScript (`ES2022`) and uses ESNext modules with bundler resolution, a combination that works well with Vite. It turns on `strict`, `esModuleInterop` and `skipLibCheck`, and sets the output directory to `dist`. The `include` array picks up the Model Context Protocol server code in the project root and the UI code in `src/`.

```json
{
  "compilerOptions": {
    "target": "ES2022",
    "module": "ESNext",
    "moduleResolution": "bundler",
    "strict": true,
    "esModuleInterop": true,
    "skipLibCheck": true,
    "outDir": "dist"
  },
  "include": ["*.ts", "src/**/*.ts"]
}
```